**Which hostnames should the tenant allowlist rule match for Claude for Government, and can we leave them out of TLS inspection?**

Match the Claude for Government domains you were given during onboarding, plus your agency's own custom domain if you have one. You can't exempt these hosts from TLS inspection. Claude for Government is served over HTTPS, so the appliance has to inspect the encrypted request in order to add the `Anthropic-Allowed-Tenant-Ids` header, which carries the list of tenants allowed from your network. A request that arrives without that header has no tenant restriction applied.